**`COLUMNS` and `LINES` for Claude Code status line commands**

`COLUMNS` and `LINES` are environment variables that Claude Code began passing to status line commands in version 2.1.153. A status line command is the script that produces the output shown in the Claude Code status line. With the two variables available, such a script can size its output to the width of the terminal.